When Go code lists Claude Message Batches, which are sets of Messages API requests run asynchronously, it can supply a numeric limit in the list parameters. The number goes inside an SDK helper call before it is assigned to the field. For a value of 20, the code looks like this:

```go
params := anthropic.MessageBatchListParams{Limit: anthropic.Int(20)}
iter := client.Messages.Batches.ListAutoPaging(ctx, params)
```

The helper in the Claude Go SDK is `anthropic.Int`, and the field that it fills is `Limit` on `MessageBatchListParams`.